**Is it true that Anthropic's Claude has something to do with Amazon's Alexa+?**

Yes, that's right. Anthropic announced that Claude models are helping power Alexa+. The wording matters: Anthropic said Claude models are "helping power" Alexa+, and the plural "models" refers to Claude generally, without naming a particular version.

Anthropic described the Alexa+ collaboration as one piece of a larger relationship, its ongoing partnership with Amazon. According to Anthropic, the aim of that partnership is to deliver advanced AI technology to both businesses and consumers around the world. The announcement appears among Anthropic's customer case studies under the title "Claude and Alexa+," where the product listed is the Claude Platform.